**I run one long-lived Claude Agent SDK worker for all tenants, signed in with my claude.ai login. Can it attribute usage per tenant?**

Two things have to change. Attribution from the Claude Agent SDK or Claude Code works by adding the end customer's `uprof_` user profile ID as a custom header:

```text
anthropic-user-profile-id: uprof_011CZkZCu8hGbp5mYRQgUmz9
```

A custom header applies to the whole process, so a shared worker can't separate tenants. Run a separate process for each end customer. The login also needs replacing: use a credential from the organization that created the user profile, not a claude.ai login.

If you run on Amazon Bedrock, contact your Anthropic account team instead of using this header setup.